Executable code, on-demand documentation, and templates each have a designated place in an Agent Skill, the folder format that packages expertise for agents. Code goes in `scripts/`, documentation the agent reads when needed goes in `references/`, and templates and other resources go in `assets/`. All three folders are optional, since only SKILL.md is required. The document that defines them is the open Agent Skills specification.